**Q: I'm new to quality work and I'm trying out the Claude for Manufacturing plugin. When it writes a nonconformance report, what does it accept as a "requirement," and where does it expect to find one?**

The plugin's ncr-writeup skill accepts a requirement only when it is "stated, measurable, and locatable in a document." All three conditions apply, so an expectation that isn't written in a document doesn't qualify. The skill names four sources, listed roughly in order of how often each turns out to be the right one:

1. Customer drawing
2. Internal specification
3. Standard clause
4. Customer purchase-order requirement

The customer drawing is therefore the most frequent source in that rough ranking, and the purchase-order requirement comes last.